Most doubts about Claude Code go away after the doubter has one good experience with it, so a general debate about the tool seldom helps. A better reply grants that the worry is reasonable, recasts it in a sentence or two, and suggests trying one specific thing on code the skeptic owns. This approach of acknowledging, reframing and demonstrating comes from the guidance on common concerns in the Claude Code champion kit.